A dog groomer wants a dozen captions and dreads rejecting all of them for sounding generic. Anthropic's small-business plugin addresses this in its social-content-engine skill, which tells Claude to read `../../../shared/voice-profile.md`, the shared record of how the owner writes, before drafting any caption. Claude is to anchor on the profile's never-dos before each caption, not just the first one. If the groomer has no profile yet, Claude is to build one from her own posts and confirm it with her before drafting at volume. The skill's gotchas file describes the failure this avoids: drafting 12 captions in the owner's general industry register, presenting them, and rewriting all 12 after the owner says "this doesn't sound like me."